Where to search, what counts as a match, and usually a sample of the output format make up the full instructions that one Anthropic employee sends Claude up front in a private Slack channel. When she needed feature requests consolidated, the sample was a seven-entry list from a previous launch, pasted alongside the search targets and a match definition one sentence long. This is Steph Soderborg's way of briefing Claude Tag, as Anthropic described it in August 2026.